Developers who have already moved a workload to a Claude 4.7 or later model have met the newer tokenizer, which divides text into more tokens than Claude Haiku 4.5 does. On the Claude API, the Haiku model that adopts this same tokenizer is Claude Haiku 5.5. Its predecessor, Claude Haiku 4.5, splits text with a different tokenizer, so upgrading between the two Haiku versions changes how text is converted into tokens.